A crossword publisher's clue-writing agent offers the same clue for "OBOE" week after week, since nothing it learns outlasts the job. The developer has created a memory store, the beta Claude Managed Agents feature for text that persists across sessions, and now needs the agent to read and update it.

In Python, the store is passed as a resource when the session is created:

```python
session = client.beta.sessions.create(
    agent=agent.id,
    environment_id=environment.id,
    resources=[
        {
            "type": "memory_store",
            "memory_store_id": store.id,
            "access": "read_write",
            "instructions": "Clues already published. Check before drafting and record new ones.",
        }
    ],
)
```

`read_write` lets the agent record each new clue. For code that sets beta headers by hand, this call is a session endpoint, so it takes `managed-agents-2026-04-01`. The `agent-memory-2026-07-22` header is not the one for attaching a store.